An agriculture software company fronts Claude Models on Google Cloud (Google managed) with its own proxy, which takes requests in the `rawPredict` format. A developer connecting a crop-planning agent on a self-hosted Claude Managed Agents server starts requesting a Google service account for the server.

The server gets no Google credential in this setup. With `inference.provider: gateway` and `format: vertex-raw-predict`, it sends the gateway's own credential from the `credentials` block:

```yaml
inference:
  provider: gateway
  gateway:
    url: "https://llm-gateway.example.com/v1/projects/my-project/locations/global/publishers/anthropic/models/{model}:rawPredict"
    format: vertex-raw-predict
    model_map:
      claude-opus-5-6: "claude-opus-5-6"
  credentials:
    supplier: env
    env: { var: LLM_GATEWAY_KEY }
    send_as: { header: x-api-key }
```

Here `inference.gateway.url` is the gateway's `rawPredict` route, and it must end in `/{model}:rawPredict`. The `model_map` setting pairs each model ID that an agent names with the ID that the gateway expects, and its values can't contain a colon.